**Q: Claude Code's Bash sandbox won't run on my Ubuntu machine, and the message mentions AppArmor and something called bubblewrap. What's going on?**

Ubuntu's AppArmor restriction on user namespaces can stop bubblewrap from running Claude Code's Bash sandbox. Bubblewrap is the program running the sandbox here, and its own errors start with `bwrap:`. Claude Code reports the restriction as:

```
Ubuntu's AppArmor restriction on user namespaces stops bubblewrap here
```

That message places the cause in an Ubuntu system restriction. Other errors that fall under Bash sandboxing troubleshooting in Claude Code include `bwrap: setting up uid map: Permission denied`, `bwrap: loopback: Failed RTM_NEWADDR: Operation not permitted` and, on Ubuntu, `apply-seccomp: write /proc/self/setgroups`.